Inside a theater company's network, one machine called `stage.example.com` runs tool services for lighting cues on port 7001 and sound cues on port 7002. The stage-management agent needs both, and the name resolves to a private address.

On a self-hosted Claude Managed Agents server, `mcp.allowed_hostnames` lists the exact hostnames of MCP servers that the server can connect to. To permit only those two ports, give each one its own entry: `stage.example.com:7001` and `stage.example.com:7002`. Listing `stage.example.com` alone would allow every port instead. Pick one style per host, because the server doesn't start when a host appears both ways.

For the private address, use `mcp.private_hostnames`. It names the hostnames from `mcp.allowed_hostnames` that can resolve to a private address. It has no default and no environment variable, so it goes in the settings file.